On Zoom's main REST API, one daily pool of 30,000 requests on Pro, or 60,000 on Business+ (Business, Education, Enterprise and Partners plans), is shared between the Heavy and Resource-Intensive endpoint categories. Pro allows 10 Heavy calls per second and 10 Resource-Intensive calls per minute, while Business+ allows 40 per second and 20 per minute. Free accounts get 1 Heavy call per second up to 1,000 a day, and 10 Resource-Intensive calls per minute up to 30,000 a day. The Zoom plugin for Claude records these numbers in its "Rate Limiting Strategy" page.